Project coordinators at an architecture practice take turns typing up notes during meetings, and follow-up work slips when the note-taker is busy. The practice has a Claude Enterprise plan, and the custom role capability that fits is Claude Meetings, which is in beta. Members whose role grants it can add Claude to their meetings to take notes, create artifacts, and delegate tasks.

Some coordinators also run calls that clients join. Adding Claude to those falls under a separate capability, Meetings with external guests, which lets members with the role add Claude to meetings that have external guests. The admin edits the coordinators' role in Organization settings > Roles, turns on Claude Meetings (beta) on the Capabilities tab, and makes a separate decision about Meetings with external guests.